The `/policy-redraft` skill of the regulatory-legal plugin (anthropics/claude-for-legal on GitHub) takes one argument, declared in its front matter:

```yaml
argument-hint: "[GAP-ID or gap description]"
```

A `GAP-ID` identifies an entry in the plugin's gap tracker. The skill's description says to use it when the user says "redraft the policy", "draft the policy fix" or "mark up the policy", or when gap-surfacer, the part of the plugin that finds gaps, hands off a gap for drafting.